Two identifiers are needed before Zoom can use an IAM role to write Video SDK recordings into an S3 bucket. One is the Zoom Account ID, read from the help text under the ARN field or fetched with the Get Account Settings API. The other is the role's ARN, entered in the form below:

```
arn:aws:iam::YOUR_AWS_ACCOUNT_ID:role/ZoomArchivingRole
```

Both belong to Cross Account Access, an authentication option of Zoom's BYOS (Bring Your Own Storage) documented in the Zoom plugin for Claude.